# Troubleshooting: Claude still fetches a host listed in `deniedDomains`

**Applies to:** Claude Code sessions whose runners use a self-hosted Agent Proxy, the HTTPS proxy that runners and sessions connect to.

**Symptom.** You added `wiki.example.com` to `deniedDomains` in Claude Code's sandbox settings, yet Claude keeps retrieving pages from it with the WebFetch tool. The requests may even arrive authenticated.

**Cause.** The sandbox lists govern sandboxed shell commands. A host that appears only in `deniedDomains` stays open to WebFetch for as long as the proxy allows it. Authenticated requests have a related explanation: when the proxy has a credential for a host, it attaches that credential to WebFetch requests as well.

**Fix.** Put the block where it covers both WebFetch and shell commands, which is at the proxy, and keep the runners under the runner egress rule (the rule for runners' outbound traffic). There are two ways to block at the proxy:

- Write a request hook that blocks `wiki.example.com`, and check how hooks match hosts.
- Take away everything that permits the host, so that no Claude Tag bundle and no directly added connector or domain allows it. Bundles are what decide which hosts sessions reach, apart from hosts that sessions reach without one, such as the Anthropic hosts allowed by default.

**If the host still answers after you removed its entry.** Search for a wildcard. An entry such as `*.example.com` in a bundle, or in a directly added connector or domain, can allow the host without naming it. Then confirm that the runner in question is under the egress rule.